A message in the TypeScript Agent SDK that has `type: "user"` together with `isReplay: true` is a replay of a user turn. Such a message always includes a `uuid` and a `session_id`, although both are optional on an ordinary `SDKUserMessage`. It also carries `message`, a `MessageParam`, and `parent_tool_use_id`, a string or `null`. The fields `isSynthetic`, `client_composed`, `tool_use_result` and `origin` may or may not be present. The type that describes this shape is `SDKUserMessageReplay`.